# Worked Example: User Profiles at an API Gateway

Consider a gateway that sells access to the Claude API. Three companies buy from it: a logistics firm, a game studio and a marketing agency. The gateway wants to know how Anthropic's user profiles fit this arrangement. A user profile is an opaque identifier for one end customer, sent along with every request made for that customer.

**How many profiles?** Three. The rule for any platform is one profile per end customer, which means one profile for a customer that is a company and one for a customer that is a person. All three buyers here are companies, so each gets one profile regardless of how many people work there.

**Which setting?** Gateways and resellers are covered by user profiles. For each company that buys API access, the gateway sets the profile's `access_type` to `passthrough`.

**What about individuals?** Suppose forty developers at the game studio send requests through the gateway. The studio still has one profile. If the gateway wants to tell those developers apart, it can also send an opaque identifier in `metadata.user_id`, alongside the studio's profile ID.

**What does the arrangement achieve?** Anthropic can now distinguish the logistics firm's traffic from the studio's and the agency's. If misuse shows up in the agency's traffic, a restriction or ban can be directed at the agency's user profile instead of at the gateway's entire organization.